Roughly one more screen's worth of jobs is the price of each extra chain added to test whether a designed binder is selective or works across species. The chains in question are a counter-target (a close homologue that the binder has to avoid) and the orthologues required by the team's animal models. Every candidate on the shortlist gets refolded by Claude against each of them. In Binder Gauntlet, the guide and skill from the anthropics/life-sciences repository, these findings go into section 3 of the dossier.